**Q: A colleague says debug `print()` calls in `bedrock_entrypoint.py` will never show up in CloudWatch for the Long-Horizon Coding Agent Demo. Is that true?**

Yes. The onboarding guide of Anthropic's archived riv2025-long-horizon-coding-agent-demo repository explains that only the Python `logging` module is hooked by OTEL (OpenTelemetry) auto-instrumentation. `print()` statements in `bedrock_entrypoint.py` write to stdout but don't appear in CloudWatch, which makes production issues very hard to debug. The guide says to use `logger.info()` instead, and the file sets up the logger like this:

```python
logging.basicConfig(level=logging.INFO, format='%(asctime)s [%(name)s] %(levelname)s %(message)s')
logger = logging.getLogger("agent.entrypoint")
# Use: logger.info("...") NOT print("...")
```

The logger name `agent.entrypoint` appears in CloudWatch events, so it can be used to filter for these entries.